Hana's standard shell setup exports `DO_NOT_TRACK` on every machine she uses. She is on a Max plan and wants to answer Claude's questions from her phone while a migration script gets written on her desktop. She assumes she must edit her setup first.

Remote Control, the Claude Code feature that drives a local session from the Claude app or claude.ai/code, stays available with `DO_NOT_TRACK` or `DISABLE_TELEMETRY` set. This holds on Pro, Max, Ultra, Team, and Enterprise plans, provided `CLAUDE_CODE_DISABLE_FEATURE_FLAGS` and `DISABLE_GROWTHBOOK` are both unset.

One exception concerns organizations: where the organization requires Trusted Devices, the variable must be unset wherever it is set before Remote Control can be used. Versions matter as well, because Claude Code v2.1.154 through v2.1.282 shows "Remote Control requires feature-flag evaluation" with either variable set and needs an update.